The `bedrock-runtime` endpoint of Amazon Bedrock names Claude Haiku 5.5 `global.anthropic.claude-haiku-5-5`, which succeeds the Claude Haiku 4.5 ID `global.anthropic.claude-haiku-4-5-20251001-v1:0`. On this endpoint, either model also accepts a regional prefix where `global.` stands. The `bedrock-mantle` endpoint uses a shorter form: `anthropic.claude-haiku-5-5` succeeds `anthropic.claude-haiku-4-5`. AWS's model card for Claude Haiku 5.5 lists the regions in which each endpoint serves the model.

```text
bedrock-runtime: global.anthropic.claude-haiku-5-5
bedrock-mantle:  anthropic.claude-haiku-5-5
```